**Timeline: a household whose name doesn't resolve**

This hypothetical session follows the rules of the estate-and-tax-brief skill in Anthropic's Claude for Financial Advisors plugin. Tools are found for two CRMs, Wealthbox and Redtail, and for both Schwab and Addepar.

**First message.** The reads that don't overlap go out. Schwab and Addepar both get one without any question to the advisor, because Step 4 reads every custodian, portfolio and alts platform whose tools were found and cross-checks their titling.

**Name search returns.** Wealthbox shows nothing for the household. The skill forbids Claude from checking Redtail, since which system holds the household is for the advisor to say. Claude asks right away, for instance: "I couldn't find the Vasquez household in Wealthbox — is Redtail their book of record, or do they go by another name?" The question would have come at this same moment had the search produced a match, several candidates or an unreadable error.

**The advisor names Redtail as book of record, the system to trust.** Claude's reply begins with an offer to make the choice persist, before it reads Redtail, even if the answer also supplied a different name to search. The advisor can paste "For the [household] household, treat [system] as the book of record for [data type]. Don't ask me to choose again for this household." into Settings → General → Instructions for Claude. The skill says Claude can't write those settings, so Claude neither volunteers to save it nor reports having done so.

**Results are assembled.** If Schwab and Addepar contradict each other on titling, that is Step 4's blocking conflict. Separately, the Magnitude-Conflict Convention covers two pulled systems whose figures for one household sit orders of magnitude apart: the conflict is named, and the outlier's numbers are kept out of all tables and totals instead of being cited as evidence.